**Q: Our plant has 80-odd machines, so I'm picturing Claude for Manufacturing cramming them all into one giant floor map in the daily report. Is that what I'll get?**

No. With more than 60 confirmed machines drawn, the `daily-production-report` skill uses its By area mode. It draws one schematic per zone, in the order of the plant's drawing, and each schematic has its own legend line.

An overview of the plant comes before them. It shows one block per zone, coloured by that zone's worst machine, along with the counts of machines in each state. The skill's example reads *"Cell 3: 2 poor, 1 watch, 9 OK"*. The cutoff of 60 is a starting value, to be tuned against real plants.